The `information_barriers` scopes are four Zoom classic OAuth scopes, listed under the Meeting category in the Zoom plugin's reference in anthropics/knowledge-work-plugins. `information_barriers:read:admin` and `information_barriers:read:master` cover listing Information Barrier policies and getting a policy by ID. `information_barriers:write:admin` and `information_barriers:write:master` cover creating, updating and removing policies.